**N cases × R reps**

N cases × R reps is the size of one pass over the full eval set in `/claude-api hillclimb`, the loop that iterates on a Claude app against an eval. N is the number of cases and R is the number of repetitions of each case. The figure is stated for the chosen model, together with a rough duration in minutes. It is presented alongside the question of how many rounds to run, so the user picks a round count knowing what a single pass involves.